Field limits in the Claude Tag API cap the size of each value in a Bundle credential request, such as the length of `display_name` or the number of `allowed_hosts` entries. Going outside one returns `400` with no error code. The 100-credential cap per Bundle behaves differently, since its `400` includes `credential_limit_exceeded`. The API is in beta and restricted to Claude Enterprise organizations.